Provisioning a new server for a landscaping company's estimate generator, a developer starts listing what to preload on the disk. His list includes the agent's packaged know-how and the notes it keeps, on the assumption that a machine that runs the tools must also be the permanent home of those files.

That assumption doesn't hold for Claude Managed Agents self-hosted sandboxes (beta). Anthropic stores both skills and memory stores. The environment worker, which is the process on his server that serves the `self_hosted` environment's queue, downloads the agent's skills and the session's memory stores after it claims a session's work item. His sandbox then holds a copy for that session.

He can drop both items from the preload list. One exception concerns the host: using memory stores on a macOS worker host requires preparing that host first.